`invalid_scope` is the error that a pushed authorization request receives when it combines the deprecated `org:billing_attribution` with `billing:attribution` or with `offline_access`. The rule applies to OAuth apps that use Linked billing, a beta feature of Claude Platform OAuth. Either one of the two is enough to trigger the error, so a request that uses the deprecated scope must name no other scope.

| Requested scopes | Result |
| --- | --- |
| `org:billing_attribution billing:attribution` | `invalid_scope` |
| `org:billing_attribution offline_access` | `invalid_scope` |